A city water utility launched a Claude support chatbot for questions about bills. Residents now ask it about outages, meter readings and moving house, and an engineer has sketched a redesign with three new services sitting in front of the chatbot.

Application architecture can evolve as a chatbot grows more complex, but two lighter options deserve a try before any layer is added. The first is prompt engineering: making sure the prompts are optimized and do as much as they can, with the help of Anthropic's prompt engineering guides. The second is adding more tools to the prompt, which can include prompt chains, and checking whether that achieves the required functionality. Tool use gives Claude access to the utility's APIs, so an outage lookup could be one new tool. If the tasks turn out to be incredibly varied, a separate intent classifier that routes the initial query becomes worth considering.